`resp.StopReason` decides whether a manual tool-use loop in the Claude Go SDK executes anything. The loop first deals with `pause_turn` by re-sending the request. After that, tools run only if the value equals `anthropic.StopReasonToolUse`, and every other value ends the loop. The reason is that any other kind of stop can cut a tool call off partway.

```go
// pause_turn has already been handled above
if resp.StopReason != anthropic.StopReasonToolUse {
    break
}
// run the requested tools here
```